**Reply to a colleague asking where to download the Claude Managed Agents server**

Hi Priya,

You asked how to obtain the software for self-hosted Claude Managed Agents, the option where we would run the service and the sandboxes ourselves, in a cloud account or an on-premise data center.

Access to the download is by request, and the request goes to our Anthropic account team. Before you write to them, find out whether you belong to a Claude Console organization that already has access. If you do, sign in to the Claude Console at https://platform.claude.com and switch to that organization.

You also wanted the license terms. The server software is covered by the "Software License Agreement: Claude Managed Agents Server". The text is at https://www.anthropic.com/legal/self-hosted-managed-agents-license.

Once you have a release, look in its archive for `operator-guide.md`. That is the operator guide, and each release includes one for its own version. Self-hosting means that we install every release ourselves, so take the guide from the archive of the release that you are installing.

The guide is also the way to get Claude's help. Have Claude read `operator-guide.md`, and it can then help you configure the server, run it, and write code that connects to it. For the client code, remember that our server would have the same API as the service that Anthropic hosts, so the SDK and the `ant` CLI work with it. Some features exist only on the hosted service, so check those differences before we commit.

Best,
Tomas